**Auto-lowering limits for members who show zero spend: good idea?**

*I'd reclaim Claude Enterprise budget from anyone whose spend field reads "0".*

A single reading is a weak basis for that. In the Spend Limits API, `period_to_date_spend` might read `"0"` when the spend reading is temporarily unavailable, so an active member can look idle. Treat the field as informational, not transactional.

What it measures is the member's spend accrued since the current `period` started. With `monthly`, the only supported period, that means since 00:00 UTC on the first of the month, so low values early in a month are expected. The value is a string in minor currency units (cents for USD) and might include a fraction, for example `"41280.125"`.